**I've never set up Blaxel's command-line tool on this machine. I'm assuming I have to install it myself before the Blaxel plugin's terminal skill is any use, right?**

No, you don't. The `blaxel-cli` skill, one of the two skills in the Blaxel plugin on the Claude plugin marketplace, installs the Blaxel CLI if it is not present. That command-line tool is called `bl`, and the skill uses it to manage Blaxel resources from the command line. It handles deployment of four kinds of resources: agents, sandboxes, jobs and MCP servers.